A widget-enabled tool in an MCP app has two separate registrations, as Anthropic's `build-mcp-app` skill explains. The tool declares its UI through `_meta.ui.resourceUri`, and its handler returns plain text or JSON, not the HTML. The resource is registered separately and serves the HTML. When Claude calls the tool, the host fetches that resource, renders it in an iframe, and pipes the tool's return value in via the `ontoolresult` event.

```typescript
// tool declaration
_meta: { ui: { resourceUri: "ui://widgets/contact-picker.html" } },

// handler return value
return { content: [{ type: "text", text: JSON.stringify(contacts) }] };
```